**`deploymentDisplayName`, `deploymentDisplaySubtitle` and `userContentRendererUrl`**

These three configuration keys were added for third-party (3P) deployments in Claude Desktop v1.24012.0 on 2026-07-21.

- `deploymentDisplayName` customized the deployment name shown in the account menu and sidebar.
- `deploymentDisplaySubtitle` supplied an optional subtitle shown in the same places.
- `userContentRendererUrl` set the HTTPS origin that renders artifact and file previews. When it was left unset, the default Anthropic-hosted renderer was used.